Manual extended thinking, the mode configured with `budget_tokens`, is rejected by Claude Haiku 5.5: a Claude API request that uses it returns an error. This is a breaking change from Claude Haiku 4.5. The fix is to replace `budget_tokens` with adaptive thinking, where the model itself determines when and how much to think. Adaptive thinking is on by default on Claude Haiku 5.5, and the optional `effort` parameter trades response quality against speed and cost.